Tomás maintains a bike repair shop's booking assistant. To keep chats coherent, he pastes a hand-picked sentence or two from earlier messages into each new request, and he keeps picking the wrong ones.

Because the Claude API doesn't remember earlier messages, the pattern for helping Claude remember is a saved list, and it has four parts:

- Keep one list of messages for each conversation, so every customer chat has its own.
- Save every message in that list, including Claude's replies.
- Send Claude the whole list with each new message.
- Don't change what's already in the list.

For Tomás, this replaces the selection step entirely. When a customer who described a bent rear wheel later asks how long the repair takes, the wheel message is still in that chat's list and goes to Claude along with the new question.